**Office hours: one scheduled agent per customer**

*A developer and a colleague discuss a product built on Claude Managed Agents scheduled deployments (beta, `managed-agents-2026-04-01`), where each deployment starts a session on a cron schedule.*

**Developer:** We want a separate deployment for every customer's weekly digest. Is there a ceiling?

**Colleague:** Yes, 1000 scheduled deployments per organization. If your customer count will pass that, contact Anthropic support to ask for more.

**Developer:** With hundreds of them, how do I notice that one never produced a session?

**Colleague:** Look at deployment runs instead of sessions. A run is a record with a `drun_` ID, and one is written for every trigger attempt, successful or not. That lets you audit rejected triggers apart from the session lifecycle.

**Developer:** So I loop over each customer's deployment?

**Colleague:** You can. In Python the resource is `client.beta.deployment_runs`, and `list` takes a `deployment_id`. This prints the whole history of one deployment:

```python
for run in client.beta.deployment_runs.list(deployment_id=deployment.id):
    print(run.created_at, run.session_id or run.error.type)
```

Add `has_error=True` to get only failures. Your TypeScript service would call `client.beta.deploymentRuns.list` with `has_error: true`.

**Developer:** Polling that many deployments sounds wasteful.

**Colleague:** Then react to webhooks. A `deployment_run.*` event gives you the run's ID in `data.deployment_run_id`, and you pass that value along to load the full record:

```python
run = client.beta.deployment_runs.retrieve(run_id)
```

Keep the listing code for manual runs, because they do not emit `deployment_run.*` events.